# How to keep a browser member away from the model (Claude Messages API)

The browser toolset in the Claude Messages API, `browser_toolset_20260801`, groups many browser operations, known as members, under one `tools` entry. Follow these steps to remove a member from what the model is offered.

**1. Find the member's exact name.** The name doubles as its key in `configs`. For keyboard input, forms, uploads, scripts and waiting, the names are `type`, `key`, `hold_key`, `form_input`, `file_upload`, `javascript_exec` and `wait`.

**2. Add a key for that member with `enabled` set to false.** To withhold the `type` member, write the entry like this:

```json
{"type": "browser_toolset_20260801", "configs": {"type": {"enabled": false}}}
```

The word `type` appears twice with different meanings. The outer `type` identifies the toolset. The inner `type`, inside `configs`, is the name of a member.

**3. Leave the other members out.** Any member without a key in `configs` keeps its defaults, so the object needs to list only the changes.

**4. Repeat the pattern for further members.** `key` and `hold_key` are separate members, and disabling `type` leaves their settings unchanged. To remove all three, give each one a key:

```json
{
  "type": "browser_toolset_20260801",
  "configs": {
    "type": { "enabled": false },
    "key": { "enabled": false },
    "hold_key": { "enabled": false }
  }
}
```

The `enabled` field accepts a boolean or null and is optional. A member for which it resolves to false is absent from the schema served to the model. Because each browser member has its own default, set `"enabled": true` explicitly for a member that the application depends on, and `"enabled": false` for one that must stay withheld.